# Lecture notes: finding a bug versus reporting it on Claude Sonnet 5

An automated code review has two separate acts. The model investigates the code and identifies bugs, and then it decides which of them to write down. An evaluation sees only the second act. Recall (the share of real bugs that get reported) and precision (the share of reports that are real bugs) are both computed from what was written.

This gap explains a surprise in migrations. A harness, meaning the prompts and scaffolding around the model, that was tuned for an earlier model might at first score lower recall on Claude Sonnet 5. The likely cause is the harness and not a loss of capability. Claude Sonnet 5 might examine the code just as thoroughly, spot the bugs, and then withhold the ones it judges to fall under the bar that the prompt set.

Three phrases commonly set that bar:

- "be conservative"
- "don't nitpick"
- "only report high-severity issues"

Claude Sonnet 5 might obey them more faithfully than earlier models did. Fewer investigations then turn into reported findings, and lower-severity bugs are affected most. Precision typically goes up, while measured recall can go down even though the model's underlying bug-finding ability has improved.

A reviewer that must filter its own output in one pass needs a threshold it can apply. A qualitative word such as "important" does not supply one. A concrete statement does:

```text
report any bugs that could cause incorrect behavior, a test failure, or a misleading result; only omit nits like pure style or naming preferences.
```